Anyone who asked `parse()` to stream in the 0.x `anthropic` Python SDK got no streaming: the flag on `messages.parse()` and `beta.messages.parse()` did not do what its name suggested, and 1.x dropped it. Real streaming of structured output comes from a different helper that takes the same output types, for example a Pydantic class named `Order`. That helper is `client.messages.stream()`.

```python
# 0.x
result = client.messages.parse(..., output_format=Order, stream=True)

# 1.x
with client.messages.stream(..., output_format=Order) as stream:
    message = stream.get_final_message()
```